Section 9.4, Statistical Analyses, is the part of a generated protocol that Step 4 (Clinical Protocol Operations and Statistics) of the clinical-trial-protocol skill fills with analysis methods. The skill lives in Anthropic's life-sciences repository. After the safety analyses in 9.4.4, it orders the remaining subsections as follows: 9.4.5 Baseline Descriptive Statistics, 9.4.6 Planned Interim Analyses, 9.4.7 Sub-Group Analyses, 9.4.8 Tabulation of Individual Participant Data, 9.4.9 Exploratory Analyses and 9.4.10 Missing Data Handling.